A team that already runs a Google Cloud account and wants an agent able to execute code, work with files, draw on skills and carry out long-running tasks can build it from that same account, according to Anthropic. Anthropic described this when announcing a webinar with Google Cloud set for November 17, 2026. The offering that provides these agent capabilities is called Claude Models on Google Cloud (Anthropic managed).